# Architecture Decision Record: A Script That Saves Copies of Pinned Skill Versions

**Context.** Our application calls a custom Agent Skill, meaning a folder of instructions, scripts, and resources that we uploaded through the Skills API. Messages API requests reference it in `container.skills` with an entry of this shape:

```python
{
    "type": "custom",
    "skill_id": "skill_01AbCdEfGhIjKlMnOpQrStUv",
    "version": "skver_01AbCdEfGhIjKlMnOpQrStUv",
}
```

The `skill_id` is generated, and the optional `version` accepts either a version ID like the one shown or `latest`. We pin a version ID, and we want a script that downloads the content of that version for comparison between releases.

**Relevant API surface.** The download call is `GET /v1/skills/{skill_id}/versions/{version}/content`. Two references are useful while writing the script: the Skill versions API, which deals with version management, and the Skill management API, which handles create, read, update, and delete (CRUD) operations on Skills.

**Platform facts.** Skills accept credentials for the Claude API or for a cloud platform that offers them. The feature is stable on four platforms: the Claude API, Claude Platform on AWS, Claude Models on Google Cloud (Anthropic managed), and Microsoft Foundry. Foundry carries two restrictions. Skills are offered there only on Hosted on Anthropic deployments, and the version download endpoint is unsupported.

**Decision.** The script targets our Claude API workspace and calls the download endpoint for each pinned version.

**Consequences.** The script cannot be pointed at Microsoft Foundry, because the one endpoint it relies on is missing there. If a Foundry deployment is proposed later, it must be a Hosted on Anthropic deployment to use Skills at all, and this record will need to be revisited.